**I capped a workspace's spending on the Claude API. When it's used up, I'll see a 429, correct?**

Generally not. Reaching a spend limit that you set yourself, whether on the organization or on a workspace, makes the Claude API respond with HTTP 400. That is the same status used for badly formed requests, so an alert that watches only for 429 would miss it.

One exception exists. Spend limits on the Claude Code workspace can come back as a 429 instead. Also keep your own limits separate from your usage tier's monthly spend cap, which is a different thing and does produce a 429 `rate_limit_error`.